**First week in clinic here. My memo came back with a big header and lots of bracketed bits. Can I just delete the brackets to tidy it up?**

No. The output template of the memo skill in Anthropic's claude-for-legal legal-clinic plugin opens with a banner that addresses exactly this:

```
AI-ASSISTED SCAFFOLD — THE ANALYSIS IS YOURS TO WRITE
Every [RESEARCH NEEDED] and [STUDENT ANALYSIS] block is a prompt, not
a placeholder to delete. The thinking happens when you fill them in.
```

A `[RESEARCH NEEDED]` block states the law you need to find, and a `[STUDENT ANALYSIS]` block lists the facts you need to apply that law to. Both are meant to be filled in with your own work.